**I call `requestDisplayMode({ mode: "fullscreen" })` as soon as my MCP App loads. Claude ignores it. Would a short timer help?**

A timer won't help. Claude refuses a `fullscreen` request unless there was a recent click or key press in the view, the rendered instance of your app's UI. Requests made on load or from a timer, with no recent press, are refused, so call `requestDisplayMode` directly inside a click or key handler. The view must have focus as well, so don't cancel `mousedown` on the button that makes the request. To ask for the side panel without a click, set the Claude extension field `preferredDisplayMode` to `fullscreen` in `_meta.ui` of the view's `ui://` resource on your server.